Wider coverage is the result Anthropic claims when analysts and deal teams use Claude for research and diligence: they are able to follow more names and take on more deals. A further result is that the team's earlier notes and models become searchable for analysts. These front-office outcomes are set out in the Anthropic guide "The AI investment firm."